**`org_external_key_updated` and its `updates` array**

`org_external_key_updated` is the Claude Compliance API activity type for an update to a CMEK external key config, returned by `GET /v1/compliance/activities`. It may include an `updates` array, which is optional. Every object in the array has three fields. `type` identifies the config field that changed and is one of `"display_name"`, `"geo"`, `"provider_config"` or `"unspecified"`. The strings `current_value` and `previous_value` accompany it.